Two events stop a Claude Platform workspace from using its customer-managed key (CMEK), the encryption key you hold in your own key management service. One is that the key is revoked or disabled; the other is that the key management service can't be reached. After either event, requests can keep succeeding for up to an hour, and then requests to the workspace fail. For a revoked or disabled key, that pattern applies if the key has taken effect. CMEK comes with Enterprise Frontier Safeguards (in beta) or Enterprise Data Controls.